An organization that wants a say over which mods its people run in Claude Code, or whether any run, hands that decision to its administrators. A mod is a plugin of event handlers that can change tool calls, prompts, and the interface. Administrators have the option of enforcing a policy with a mod of their own, and the mechanism for choosing whether and which mods run is managed settings.